**Q: I was told Claude Code asks permission before every edit and command, but my new terminal session just started working without prompting me. Is something misconfigured?**

Nothing is wrong. By default, new Claude Code sessions in the terminal and in VS Code start in auto mode. In that mode Claude works without routine permission prompts, and a separate model, called the classifier, checks actions such as shell commands and network requests.

What you were told about sounds like manual mode, in which Claude asks before changing a file or running most commands. To get that behavior, press Shift+Tab until the status bar shows "manual mode on." In Claude Desktop, choose "Manual" in the mode selector.